**Q: Is there a name for founders getting so absorbed in their own product that they barely notice rivals? And what do you do about it?**

Anthropic's Founder's Playbook calls it "competitor neglect" and defines it as a startup-specific tendency to concentrate so hard on your own vision and execution that you systematically underweight what others in the same space are doing. The antidote it proposes is to ask Claude for the most compelling argument that a competitor would succeed while you do not. According to the guide, Claude can analyze why the rival's approach is actually better, why customers would pick them, and why the differentiators you are counting on may be less defensible than you think.